"Running every layer of two businesses with Claude Code" is a session at Code w/ Claude 2026. Its subject is the use of Claude Code across every function of two businesses. The functions named for the session are scoping, proposals, agentic products, security scans, newsletters, market research and pushing code to production.